**Runbook for the Organization Admin: first session with Enterprise Frontier Safeguards**

Use this runbook when you enable Enterprise Frontier Safeguards (EFS, in beta) on Claude Models on Google Cloud (Anthropic managed).

**Step 1: confirm the prerequisites.**
- You hold `roles/claude.admin` on the Google Cloud project whose organization will use EFS.
- The organization has access to EFS. Obtaining that access can alter settings that cannot be restored.
- Customer-managed keys are turned on for the organization, if you intend to use your own encryption key.

**Step 2: enter through Google Cloud.** Visit Claude Platform in the Google Cloud console at `https://console.cloud.google.com/agent-platform/claude-platform` and select your project. Select **Anthropic managed**, then click **Open Claude Console**. Do this before following any other Claude Console link, since such links open in whichever Anthropic organization the browser is signed in to.

**Step 3: verify the organization.** Under **Settings** > **Organization**, the **Google Cloud project number** row must show the project's number, not its ID. An absent row probably means that you are in a different organization.

**Step 4: coordinate the handoffs.** A cloud admin runs a setup file from the Claude Console that creates the Google Cloud Storage bucket and a key and gives Anthropic access. You connect the bucket, turn on EFS workspace by workspace, and attach any key. Name the reviewers who will go through Safety Cases afterward.

**Step 5: check for Legacy ZDR.** If the organization has a Legacy Zero Data Retention (ZDR) arrangement, create a new workspace and select the **Enterprise Frontier Safeguards** card during creation. The Claude Console does not let you select that card for an existing workspace on **Legacy ZDR**. A company with both Legacy ZDR and a Business Associate Agreement (BAA) with Anthropic uses EFS in a new organization instead.